The `--renew-before` flag, passed as `--renew-before=720h`, changes how the setup component's `renew-cert` command treats a server certificate that is far from expiring. With more than 30 days of validity remaining, the command is a no-op. That makes it safe to run on a fixed schedule in a Docker Compose deployment of Claude Platform MCP tunnels (research preview) with programmatic access:

```bash
docker compose run --rm setup renew-cert --output=dir:/data --renew-before=720h
```